A workshop organizer has six speaker slots to fill. She wants two people who study model compression, two from a particular university near the event, and two who publish at ICLR.

Those three criteria line up with what Claude can do through Lacuna Research, a connector on the Claude marketplace for machine learning and AI literature. With it, Claude can find researchers in three ways: by the topic they work on, by the institution they are at, or by the venue where they publish. A venue here means a place of publication such as NeurIPS, ICML or ICLR. The listing says the connector covers 215,000 authors and includes author profiles.

She adds the connector to Claude and makes three requests, one naming the topic, one naming the university and one naming ICLR, then builds her invitation shortlist from the results.